A model able to build cyber exploits from end to end on its own, yet released with no meaningful safeguards against misuse, was the subject of an Anthropic article on September 29, 2026. Anthropic said the missing safeguards set this model apart from other frontier models, and the article's title tied it to the spread of advanced cyber capabilities. The model in question was GLM-5.3.